# Troubleshooting Claude Tag: "can't verify whether it includes guests"

**Symptom.** Someone mentions Claude in a Slack channel, and Claude Tag (Claude working in Slack) replies:

> This channel is shared across multiple workspaces, and Claude can't verify whether it includes guests, so Claude can't respond here.

A second wording appears when the channel is shared with a workspace in your Enterprise Grid where the Claude app isn't installed:

> This channel is shared with a workspace Claude hasn't been added to, so Claude can't check the channel for guests and can't respond here. A Slack org admin can add Claude to that workspace.

**Cause.** Despite the mention of sharing, both replies come from the guest check, which Claude runs before it replies in a channel. The setting **How should Claude work in channels with guests** is on **Restrict**, its default, for the scope that covers the channel, and Claude can't verify who the members are. Most often that is because the channel is shared across an Enterprise Grid organization.

**Where else it shows up.** The check also covers requests that start in another conversation. If you ask Claude elsewhere to post a message in that channel, it refuses with a message ending "shared across multiple workspaces and Claude can't verify whether it includes guests".

**Fix.** Read the reply closely, because the wording decides the remedy.

1. If it says the channel is shared with a workspace Claude hasn't been added to, ask a Slack org admin to add the Claude app to that workspace. The membership check can run once every workspace sharing the channel has the app.
2. If it says nothing about such a workspace, use a channel that belongs to a single workspace.